**Manual setup of an MCP App**

Manual setup is one of two ways to start an MCP App, an interactive UI application built on Model Context Protocol (MCP) tools and resources. The other way is to have an AI coding agent scaffold the project with the `create-mcp-app` skill. Manual setup suits developers who aren't using such an agent and those who want to understand how the project is put together. It has four steps: create the project structure, install dependencies, configure the project, and then implement the server and the UI. Node.js 20 or higher is required.